Rule R6 in the math reference of Anthropic's `k12-lesson-differentiation` skill includes the instruction "Do not announce scaffold removals to students." A scaffold is a support, such as an organizer or diagram, printed with a problem. If one appears on Problem 1 but not on Problem 3, its absence is silent, with no label, aside or comment. The reference gives two phrasings to avoid: "(No organizer this time)" and "Try it without the diagram".